**Which fields go on a trial card in Anthropic's Clinical Trial Forecast skill?**

The `trial_checklist_condense` prompt lays out the card, called `card_markdown`, in a set sequence. It starts with a bold heading:

```
**NCT / acronym — asset (mechanism), sponsor**
```

The fields that follow are separated by middle dots:

- phase/status
- N
- design, with comparator and background therapy
- population
- the primary endpoint at its timepoint, written `primary endpoint@timepoint`
- headline results per arm, or the expected readout
- whether the primary endpoint was met (`met primary?`)
- sites/countries
- data-quality and estimand notes
- why the trial matters for the report goal, written `why it matters for: {{goal}}`

`{{goal}}` is the placeholder for the report goal. The whole card has to fit within 250 words.